**Declaring structured content for a tool that builds its own result (Python MCP SDK)**

Some Model Context Protocol (MCP) tools assemble their own result object so that they can pair hand-formatted text with JSON. Such a tool states which Pydantic model describes the JSON, and the Python MCP SDK (2.4.0 or higher) turns that model into the output schema that clients see. The model goes second in the function's return annotation, after the result class. For the weather tutorial's alerts tool, the annotation is `Annotated[CallToolResult, Alerts]`, and its forecast tool uses `Annotated[CallToolResult, Forecast]`.

```python
from typing import Annotated

async def get_alerts(
    state: Annotated[str, Field(min_length=2, max_length=2, description="Two-letter US state code (e.g. CA, NY)")],
) -> Annotated[CallToolResult, Alerts]:
    """Get weather alerts for a US state."""
    ...
```